Test fixtures for a beekeeping-supply shop's Claude integration were all copied from one template: a `data` array plus `next_page`. The tests pass, yet in production the code that lists available models never gets past its first response.

The fixture has the wrong shape. Claude API list endpoints page through results with cursors, which are markers for a position in the list, and they use one of two schemes:

- Many list endpoints accept a `page` query parameter and respond with `next_page`.
- The Models API, the Message Batches API, and several Admin API endpoints accept `after_id` and `before_id`, and respond with `has_more`, `first_id`, and `last_id`.

The `GET /v1/models` fixture therefore needs `has_more`, `first_id`, and `last_id`, and the client must send `after_id` or `before_id` rather than `page`. Before writing any other fixture, the developer should read that endpoint's reference page, which gives its exact pagination fields.